To catch tickets that Claude won't classify, a developer at a home appliance repair service scans each reply for apologetic phrases such as "sorry" and "can't". The word list keeps growing, and it runs only after the code has already read the reply's text.

The Claude API marks a declined request on the response itself: `stop_reason` is `"refusal"`. A declined response has no complete text to parse, so the test belongs before any text is read. Anthropic's Python deployment example, which sends tickets to Claude Haiku 5.5 (`claude-haiku-5-5`), stops with an error at that point:

```python
message = client.messages.create(
    model="claude-haiku-5-5",
    max_tokens=2048,
    output_config={"effort": "low"},
    messages=[{"role": "user", "content": classification_prompt}],
    stream=False,
)
if message.stop_reason == "refusal":
    raise RuntimeError("Claude declined to classify this ticket.")
summary_and_intent = next(
    (block.text for block in message.content if block.type == "text"), ""
)
```

The phrase list can go, since only responses that were not declined reach the extraction of the summary and the category label.